**Q: I've read how the shared non-promptable profile works on Claude Platform. We deploy through a cloud provider. Can I copy that design and create the profile today?**

Hold off and contact your account team first. For a non-promptable offering with Enterprise Frontier Safeguards (EFS) on a cloud platform, ask them which requirements apply before you create any user profiles.

The rules you read, where one profile marked as non-promptable covers most end customers and most of them need no eligibility, are stated for Claude Platform. Don't assume they carry over to a cloud platform. Claude Platform on AWS is treated as a cloud platform here, so a deployment there needs the same conversation with your account team.